**Where personal data can sit in an upload request (Inference hooks file checks, beta)**

Personal data may turn up in three places when Anthropic asks an AI security server for a verdict on an upload: the details of the user, the name of the file, and the file itself. A developer building this server for Inference hooks, a Claude Enterprise feature, should make sure none of the three lands in general-purpose logs. In the JSON body of the request, known as a file frame, they are the top-level `actor` object and the `file_name` and `content` fields of the `file` object.